**Worked example: joining a Zoom Video SDK session from C++ on Windows**

The `video-sdk/windows` skill in the Zoom plugin (partner-built, in Anthropic's knowledge-work-plugins repository) gives a five-step quick start for the Zoom Video SDK for Windows. The file begins with `windows.h`, three Zoom headers and the `USING_ZOOM_VIDEO_SDK_NAMESPACE` macro.

```cpp
#include <windows.h>
#include "zoom_video_sdk_api.h"
#include "zoom_video_sdk_interface.h"
#include "zoom_video_sdk_delegate_interface.h"

USING_ZOOM_VIDEO_SDK_NAMESPACE

IZoomVideoSDK* video_sdk_obj = CreateZoomVideoSDKObj();

ZoomVideoSDKInitParams init_params;
init_params.domain = L"https://zoom.us";
init_params.enableLog = true;
init_params.logFilePrefix = L"zoom_win_video";
init_params.videoRawDataMemoryMode = ZoomVideoSDKRawDataMemoryModeHeap;
init_params.shareRawDataMemoryMode = ZoomVideoSDKRawDataMemoryModeHeap;
init_params.audioRawDataMemoryMode = ZoomVideoSDKRawDataMemoryModeHeap;
ZoomVideoSDKErrors err = video_sdk_obj->initialize(init_params);

video_sdk_obj->addListener(myDelegate);

ZoomVideoSDKSessionContext session_context;
session_context.sessionName = L"my-session";
session_context.userName = L"Windows User";
session_context.token = L"your-jwt-token";
session_context.videoOption.localVideoOn = false;
session_context.audioOption.connect = false;
session_context.audioOption.mute = true;
IZoomVideoSDKSession* session = video_sdk_obj->joinSession(session_context);

bool running = true;
while (running) {
    MSG msg;
    while (PeekMessage(&msg, NULL, 0, 0, PM_REMOVE)) {
        TranslateMessage(&msg);
        DispatchMessage(&msg);
    }
    // Your application logic here
    Sleep(10);
}
```

Step one creates the SDK object, an `IZoomVideoSDK*`. Step two initializes it with the Zoom domain, logging switched on, a log file prefix, and heap mode for video, share and audio raw data; `initialize` reports its outcome as a `ZoomVideoSDKErrors` value. In step three, `myDelegate` is registered as the event listener.

Step four joins the session. The context holds the session name, the user name and a JWT token, and the example starts with local video off and audio muted. The skill flags `audioOption.connect = false` as important, with audio to be connected after the join. The call returns an `IZoomVideoSDKSession*`.

The fifth step is the message pump, the loop that processes Windows messages. The skill labels it critical, since SDK callbacks need it in order to work.